Changing tools partway through a Claude conversation comes in two beta forms with unequal reach. Changes made by reference are documented for six platforms: Google Cloud Vertex AI, Claude in Amazon Bedrock (`bedrock-mantle`), Microsoft Foundry, Claude Models on Google Cloud (Anthropic managed), Claude Platform on AWS and the Claude API. That form is `mid-conversation-tool-changes-2026-07-01`. Placing a tool's definition inside a message is documented only for the last four of those, without Vertex AI or Bedrock, and its beta is `inline-tools-2026-09-15`.